**Seeing every Plugin created under an organization**

For an inventory of Plugins that includes what members keep in their personal plugin marketplaces as well as what sits in the organization's own marketplaces, send `GET /v1/organizations/plugins` to the Claude API. The most recently created Plugins appear at the top of the list. Among the beta Organization endpoints, this operation is called List Plugins.